Generator-verifier, in which one agent produces output and another accepts or rejects it, is described by Anthropic as the simplest multi-agent pattern and among the most deployed. Anthropic first introduced it in an earlier post under the name "verification subagent" pattern. Its April 10, 2026 article on multi-agent coordination patterns uses the broader generator-verifier framing because the generator need not be an orchestrator.